With ten minutes before a demo to a client, a QA tester named Olu needs a fast way to tell whether the embedded Zoom call in a React Native app is basically healthy.

The Zoom plugin for Claude offers three quick probes in its Meeting SDK React Native preflight runbook. The first is that initialization and authentication succeed before any attempt to join or start a meeting. The second is that the join or start flow completes once on the target platform without stale state. The third is that the core media controls, which are audio, video and share, respond to the expected events.

Olu checks that init and auth finish ahead of the join, runs a single join on the platform being demoed, and then tries audio, video and share in turn.